**Covered Models: the three permitted retention setups**

A Covered Model (Claude Opus 5.6, or version 5, 5.1 or 5.2 of Claude Fable or Claude Mythos) can run under any of three setups:

1. **30-day retention.** An organization with legacy zero data retention (Legacy ZDR) enables it workspace by workspace.
2. **EFS ZDR.** Enterprise Frontier Safeguards, in beta, is open to organizations that qualify. Protected health information (PHI) must never be sent to a workspace that uses EFS.
3. **Legacy ZDR.** Rules vary by model: eligibility for Claude Opus 5.6, and express authorization from Anthropic for the Claude Fable and Claude Mythos models.